"No figure goes in bare, anywhere in the doc" is a rule of the pre-meeting skill in Anthropic's Claude for Financial Advisors plugin. Each risk, scenario, drift, allocation or concentration figure in the prep doc is paired with the household's own reference: its IPS (investment policy statement) band, its assigned model's risk profile, or a stated tolerance that the run already pulled from meeting notes. The figure is framed strictly as within or outside that reference, never as good or bad. If none of the three is on file, the doc says "no stated reference on file", and Claude neither invents a reference nor drops the figure.